**Q: How should I design an agent that will run unattended on a schedule? I'm reusing one from an interactive setup where it asks for approval before some tool calls. We use self-hosted Claude Managed Agents.**

Remove the reasons for it to wait. A scheduled run can stop to wait for a person, and a wait for approval can hold a worker for an hour. Two changes help:

- Give the agent tools that need no approval.
- State in the run's first message that nobody is available to answer questions, for example: "This is a scheduled run. Nobody is here to answer questions."

Your interactive agent's approval steps are exactly what could stall a scheduled run.